**Which knob really stops Claude Haiku 4.5, `budget_tokens` or `max_tokens`? And can I zero it out?**

`max_tokens` is the one that stops it. In extended thinking (deprecated; thinking type `"enabled"`), it is the hard limit. `budget_tokens` isn't enforced when it's used up, so with a budget of 3,000, Claude Haiku 4.5 may think for fewer than 3,000 tokens or for more. Any firm ceiling belongs in `max_tokens`.

Zero isn't allowed, though. A request that combines extended thinking with `max_tokens: 0` returns a 400 error, which means cache pre-warming isn't possible with extended thinking.